The connectors page at claude.ai/customize/connectors is where you remove the GitHub token that `/web-setup` stored in your Claude account for Claude Code cloud sessions. Disconnecting GitHub there deletes whichever GitHub credentials your cloud sessions use, from the browser or from `/web-setup`, and those sessions have no GitHub access until you connect again. The step doesn't touch GitHub itself: your local `gh` remains signed in and the token stays valid on GitHub.